`client.beta.sessions.events.send()` in the TypeScript SDK also handles interruption in Claude Managed Agents, because `user.interrupt` is sent as a normal event:

```ts
await client.beta.sessions.events.send(session.id, {
  events: [{ type: 'user.interrupt' }],
})
```

The effect is not instant. The session keeps running until it reaches a safe boundary and then goes idle. One exception applies: if the session is paused at its budget, the interrupt is accepted and ignored, and it never appears on the stream.